**Can I give Claude a different set of tools partway through a run?**

*Chatty question, sorry! I'm using the Go SDK's automatic tool loop. Halfway through a conversation I'd love to hand Claude a new tool and take an old one away. Is the tool list locked once I start?*

It isn't locked. The Anthropic Go SDK's beta tool runner (`BetaToolRunner`, the helper that runs the tool use loop) has two methods that change the available tools mid-run: `AddTools(tool)` adds one and `RemoveTools(tool)` takes one away.

Both need a beta flag, so put `anthropic.AnthropicBetaInlineTools2026_09_15` in `Betas`. The slice you pass to `client.Beta.Messages.NewToolRunner` supplies the tools at the start, and these two calls on the runner adjust the set after that.